**Is the type check on content blocks just defensive clutter?**

*I'm tidying our PHP code and want to replace the loop-and-if around Claude's response with a direct read of element zero. Harmless?*

Keep the check. In Anthropic's PHP SDK, `$message->content` holds polymorphic blocks, meaning objects of different classes: `TextBlock`, `ToolUseBlock` and `ThinkingBlock`. Nothing guarantees that the first one is text. When extended thinking is enabled, for example, a `ThinkingBlock` can come first, and accessing `->text` on `content[0]` throws whenever that block is not a `TextBlock`.

If the goal is only the first piece of text, this version is short and safe:

```php
foreach ($message->content as $block) {
    if ($block->type === 'text') {
        echo $block->text;
        break;
    }
}
```